Tracing a bug report back to the exact commit behind the plugin version a member was served cannot rest on the SHA shown on the marketplace object. The Claude Enterprise Plugins API puts there only the commit read from the repository by the last synchronization, and the versions being served may have come from a different one. Marketplaces that are not synchronized show `null` in its place. That SHA, for example `9fceb02d0ae598e95dc970b74767f19372d61af8`, is the field `last_sync_read_sha`.